Claude for PowerPoint converts bullet-heavy slides into scannable visual layouts that use the template's color scheme and fonts. For a slide with four trend sections, an example prompt is: "Convert the slide into a visual layout with four blocks, one per trend. Each block should have the trend name, the key metric or growth figure, and one sentence on why it matters." Claude produced four evenly spaced content blocks in response.